A trainee in private equity fund accounting is puzzled about one investor's share of the quarter's result. Should the manager's fee and the fund's costs come off before or after the investor's percentage is applied?

In the capital account formula of the nav-tieout skill, part of the statement-auditor plugin in Anthropic's anthropics/financial-services repository, they come off first. The allocated net income or loss of an LP (limited partner) is:

```
LP% × (realized + unrealized P&L − management fee − fund expenses)
```

Realized and unrealized profit and loss are added, the management fee and fund expenses are subtracted, and the LP's percentage multiplies the total. As a made-up illustration, realized P&L of 600, unrealized P&L of 500, a fee of 70 and expenses of 30 net to 1,000, so a 10% LP is allocated 100. Carried interest is a separate line, deducted afterward if it crystallized this period.